**Questions and answers: Zoho Mail in the Claude marketplace**

*What is the Zoho Mail listing?*
It is the Claude marketplace entry on claude.com for the Zoho Mail MCP Server, also called the Zoho Mail MCP connector. Its summary line reads: "Zoho Mail MCP Server lets AI assistants access and manage emails using natural language."

*How is it added?*
The marketplace page offers an "Add to Claude" option, which opens in a new tab.

*Does it handle only messages?*
No. According to the listing, the connector works with folders, contacts and related mail activities as well as emails. It can search them, read them, organize them and manage them.

*How many tools does it expose?*
Four. A tool here is a named function that the connector makes available to the assistant. The listing names them as follows:

```
ZohoMCP_executeTool
ZohoMCP_getFeatures
ZohoMCP_getSchema
ZohoMCP_listTools
```

*Is any tool named after a mail action such as searching or reading?*
None of the four names mentions search, reading, folders or contacts. Those abilities come from the listing's written description of the connector, while the tool list holds only the four names above. Every name begins with the prefix `ZohoMCP_`, followed by `executeTool`, `getFeatures`, `getSchema` or `listTools`.

*Does the user have to type those tool names?*
The listing presents natural language as the means by which AI assistants interact with email and mailbox data through the Zoho Mail connector, and it shows the tool names as a separate list.